**Security scanning is split between package hosts and aggregators**

Checking a public Model Context Protocol (MCP) server for security problems falls to two groups: the package registries that hold the server's code, and the downstream aggregators (marketplaces, for example) that consume server metadata. This division exists because the MCP Registry, the official metadata repository for publicly accessible MCP servers, hands the scanning job to those two parties. A developer asking where a listed server gets scanned should therefore look at the package host and at the aggregator. The MCP Registry remains in preview and may see breaking changes or data resets ahead of general availability.